Marta runs support for a design agency whose clients join review calls from their Macs through the agency's web app. Clients on Apple's browser keep reporting three things: they cannot hide the room behind them, a video playing in their tab is silent for everyone else, and some cannot show their screen at all.

These match the three Safari limitations that the Zoom plugin for Claude records in its browser-support reference for the Zoom Meeting SDK for Web. Safari has no virtual background support and no tab audio sharing, and sending a screen share is limited to Safari 17+ on macOS Sonoma. The reference's screen sharing recommendations narrow that last point: the Safari 17+ and Sonoma requirement applies to Client View, one of the SDK's two web views, while Component View works on earlier Safari versions. Marta should ask which view the app uses.